A game studio prototyped its interactive story narrator on the Claude API with Claude Mythos 5.2. Whenever the player enters a new chapter, the game slips fresh narration rules into the ongoing conversation. The studio now plans to move to Claude Platform on AWS and wants to keep that behavior.

The technique is a mid-conversation system message, a `role: "system"` entry appended to `messages` so that earlier turns still read from the prompt cache. Claude Platform on AWS supports it on ten models: Claude Fable 5.2, Claude Fable 5.1, Claude Fable 5, Claude Opus 5.6, Claude Opus 5.5, Claude Opus 5, Claude Opus 4.8, Claude Sonnet 5.6, Claude Sonnet 5.5 and Claude Haiku 5.5. No Claude Mythos model is listed for this feature on that platform. To keep the chapter rules arriving mid-conversation, the studio picks one of the ten, for example Claude Fable 5.2 or Claude Opus 5.6.